# What can happen when the first message arrives

Typing "please summarize what you did" to a freshly unpaused agent seems harmless. On a self-hosted Claude Managed Agents server, that message can set off other work.

The starting state depends on timing. `POST /v1/agents/{agent_id}/unpause`, sent to `$ANTHROPIC_BASE_URL` with the beta header `anthropic-beta: managed-agents-2026-04-01`, returns the agent as `active`. If it was sent before the status reached `paused`, a worker can run an open tool call with no message at all, or the agent can answer an earlier message. Otherwise, each of the agent's own sessions waits for a message or an answer to an open call, unless one of its workflow runs ends. A coordinator's session, which uses the agent as a subagent, can run the agent's work right away.

Two things can follow the message:

- **An interrupted call runs again**, in a sandbox with the same `/workspace`.
- **A failed or empty model call is repeated**, if it was the session's last one. The agent can call tools before reading your message. A late or repeated tool result can also restart a failed call.

Archiving the session rules out all of these, at a price: it is permanent, and `/workspace` can be lost at the stack's next check, possibly at once.

For unfinished turns, the alternative is to hold back applications and your own workers while an administrator ends the turns with `user.interrupt` events. An interrupt closes open tool calls, yet the agent can then answer an earlier message and call tools. Repeat until the session is `idle` with no `session.thread_status_running` event newer than the last interrupt, or `idle` with `stop_reason.type` `budget_reached` on its newest `session.status_idle` event.